An engineer on a customer-survey analysis tool has entered a project number, bucket name and region in the Claude Console. He is about to drop the setup file into his crowded infrastructure folder and work out the commands himself.

He is creating a Google Cloud bucket for customer-owned storage, the Enterprise Frontier Safeguards (EFS, in beta) feature that keeps a workspace's Sealed Safety Data in the customer's cloud account. The **Connect storage** dialog continues this way:

1. Select **Terraform**.
2. Enter the project's ID. The earlier step used the project's number, which is a different value.
3. Download `customer-bucket-setup-gcs.tf` to an empty folder.
4. Run the commands in that folder.

The dialog displays the two `terraform` commands with his own values filled in, so he can copy them. Applying the file creates the bucket, its `HSM` Cloud KMS key, custom roles and grants to Anthropic's accounts.